Bundle repositories in the Claude Tag API (beta, Claude Enterprise organizations only) fit three situations. In the first, a pipeline grants a team's GitHub repositories to Claude or removes them. In the second, you keep the list of repositories that Claude can use from Slack under version control. In the third, Claude should read a repository without writing to it. A change that you make only once belongs elsewhere: edit the Claude Tag Bundle in claude.ai.